**Taking up Claude's offer more than a day later**

Suppose Claude Tag offered you help on a card in a Slack thread, labeled "From Claude, only you can see this," and you come back two days later wanting that help. Ask for it by @-mentioning Claude in the thread. The mention is needed because the card was a private suggestion, and private suggestions last one day before expiring.